What does a C# request need for cache diagnostics on the Claude API? It stays on the non-beta `client.Messages.*` path, where `ContentBlockParam` and `CacheControlEphemeral` are the types that go with the feature. The diagnostics setting itself is one nested property: the request assigns a new object to `Diagnostics` and, within it, fills in `PreviousMessageID`, spelled with both letters of `ID` in capitals.

```csharp
Diagnostics = new() { PreviousMessageID = ... },   // "..." is the value to supply
```